**Q: Our web app calls Claude, and a teammate wants to drop the key into the front-end code and commit it so everyone has it. That feels wrong. How should we be handling it?**

Your instinct is right. A Developer API key is a secret, created in the Claude Console and sent with each request, and three places are off limits for it: source control, client-side code, and prompts. Your teammate's plan hits two of them. Keep the key in a secrets manager instead, and rotate it on a schedule. Should you ever suspect that a key has leaked, disable or delete it; the API keys page in the Claude Console offers both actions.